Changing a setting of the computer-use-best-practices agent (Anthropic's claude-quickstarts repository) does not require touching `constants.py`, where the `Config` dataclass lives. Overrides can be kept in a TOML file copied from `config.example.toml`:

```bash
#   .env:      CU_CONFIG=config.toml
#   config.toml:
#     enable_advisor_tool = true
#     image_prune_strategy = "none"
```

A one-off change, such as `CU_JPEG_QUALITY=85` or `CU_ENABLE_BROWSER_USE_TOOLS=false`, uses a per-field environment variable, which takes precedence when the TOML file sets the same field. The shell and `.env` both accept `CU_CONFIG` and the `CU_<FIELD_NAME>=value` variables.